**Q: Our Claude search agent occasionally racks up very expensive runs. Would delegating to cheaper worker models tame those?**

It might, depending on how hard your searches are. That design is the orchestrator pattern: a frontier model plans and hands bulk work to cheaper workers. On routine search work, Anthropic found it paid as tail insurance, which means protection against the costliest tasks. Average cost was about half, and cost at the expensive tail was lower still. On the harder full set, however, the result reversed. Since an orchestrator is an architecture change, validate it on your own traffic, including your hardest searches, before assuming the routine-search result applies to you.